**Q: What license is the Claude Code Base Action under?**

The Claude Code Base Action project is licensed under the MIT License. Its README states this and points readers to the project's LICENSE file for the details. The Base Action is the GitHub Action, referenced in workflows as `anthropics/claude-code-base-action@beta`, that installs and runs Claude Code inside GitHub Actions so that custom workflows can be built on top of it. Its README is at `base-action/README.md` in the `anthropics/claude-code-action` GitHub repository.